**What happens when messages exceed the 32 MB API limit**

A conversation whose messages alone go over the API's 32 MB limit ends its turn with an error in the Claude Agent SDK for TypeScript. Earlier versions labeled that ending `"image_error"`. Release 0.3.229 switched the `terminal_reason` to `"api_error"`, so code that checked for `"image_error"` in this case no longer matches it. To identify this cause, read `error_details` on `StopFailure`, which is `"request_body_over_limit: …"`.